**`_browser_state(context)`**

`_browser_state` is the method through which every browser toolset driver in the Anthropic Python SDK reports the browser. The SDK invokes it after each call, including failed and refused ones. It returns all open tabs and drains the state changes:

```py
def _browser_state(self, context: BetaToolsetCallContext) -> BetaBrowserState:
    return BetaBrowserState(
        tabs=[{"tab_id": t.id, "title": t.title, "url": t.url, "active": t.active} for t in self.backend.tabs()],
        state_changes=self.backend.drain_changes(),
    )
```

State changes cover opened tabs and downloads (the `BetaBrowserStateChange*Param` types), plus one `BetaDialogDismissed(kind=..., message=...)` per native dialog you dismiss, because no member answers a dialog. An exception raised here stops the run, so catch failures inside the method.